`setNextParams()` belongs inside a conditional branch in the Java SDK's beta tool runner for the Claude API. Each call makes the runner skip its automatic append, so limiting it to one case, such as the `max_tokens` stop reason, keeps the loop converging. Normally completed turns fall through, are appended by the runner, and end the loop when no tool calls remain.

```java
for (BetaMessage message : runner) {
    if (BetaStopReason.MAX_TOKENS.equals(message.stopReason().orElse(null))) {
        if (runner.params().maxTokens() >= 8192) break;
        runner.setNextParams(runner.params().toBuilder().maxTokens(8192).build());
    }
    // other turns: no mutation
}
```